**Q: I read that Claude already saved Advantage Solutions 70,000 hours. Is that a measured result?**

It is a projection. Advantage Solutions projected that a compliance tool it was building, in part with Claude Code, would redirect over 70,000 labor hours a year to teammate training and floor presence. Anthropic's case study describes the tool as on track for that estimate.

The hours come from event managers, who oversee in-store product demos. Each shift, a manager checks off supply availability and compliance items with highlighters and paper, which takes 20 to 30 minutes. The tool lets the manager photograph the cart setup and get a verified compliance check in minutes. Chief AI Officer Bethany Miles said: "It means they could be on the floor more with our teammates, helping other teammates get training."